**Which token to use when a thread returns a later response**

While recovering a paused turn on a message thread, an application may receive a response newer than the one it tried to continue from. That response belongs to the same turn and follows the earlier ones. When it is itself paused, the application switches to its token for further resuming requests and stops sending the older one. The rule covers continue requests in the Claude API's Resumable Messages beta that return an `error_code` with the `thread_` prefix.